**`session.end` hooks in Claude Code mods**

`session.end` hooks in Claude Code mods share one time allowance. All of them together get as long as the SessionEnd hook budget, which is 1.5 seconds unless you change it. The count starts when the `SessionEnd` hooks defined in your settings finish. Because the time is collective, a mod (a plugin with a hooks module) can't assume the full 1.5 seconds for its own `session.end` hook when others are registered.